**Q: Slides vs. Design in Claude's artifact templates: which one do I pick? I have a pitch deck to make and also some app screen mockups.**

Use one for each job. The Slides template starts a deck, which you can present, restyle with a design system (a saved set of colors, fonts and components), and export to PowerPoint. That fits the pitch. The Design template is for laying out screens, flows and graphics as artboards that you can edit by hand, so it fits the app mockups.

Templates are the starting points you pick when creating an artifact in Claude. On Team and Enterprise plans, admins choose which are available under Templates in Organization settings > Artifacts, so ask yours if either one is missing.